**Using the Pareto frontier at cutover**

The Pareto frontier guides the cutover decision in Claude API cost optimization, the choice of which configuration moves into production. Each candidate is plotted by its score against its cost per task. The frontier consists of the candidates that no other candidate beats on one axis without losing on the other, and the decision is read from those points. The cost axis is cost per task, not cost per token.